Amara's HR directory action returns a list of employees. Because tool inputs must be wrapped in an object, she assumed results needed the same wrapper and added a needless outer layer. The Model Context Protocol (MCP) 2026-07-28 schema does not ask for that. A `Tool` may include an optional `outputSchema`, which defines the structure of what comes back in the `structuredContent` field of a `CallToolResult`. It can be any valid JSON Schema 2020-12, so its root, unlike that of `inputSchema`, need not be an object. Amara can describe an array directly:

```json
{
  "name": "list_users",
  "inputSchema": { "type": "object", "properties": {} },
  "outputSchema": {
    "type": "array",
    "items": {
      "type": "object",
      "properties": {
        "id": { "type": "string" },
        "name": { "type": "string" },
        "email": { "type": "string" }
      },
      "required": ["id", "name", "email"]
    }
  }
}
```